**Re-entering fan-out mode after it has ended**

Picture a session that reviews a repository with parallel subagents, switches the mode off for a short summary, and switches it on again for a second review. On that third turn, Anthropic's Python orchestration mode example for the Claude API repeats the entire `MODE_ENTER` system message, not the short refresher, and starts the refresher count at zero. This happens because sending `MODE_EXIT` on the summary turn cleared the `ModeAgent` flag `_mode_announced`. Mid-conversation system messages like these require a supporting model and platform.

```python
if self.mode_on:
    if not self._mode_announced:
        self._mode_announced = True
        self._turns_since_reminder = 0
        due.append({"role": "system", "content": MODE_ENTER})
```